Answering **No** to the protected health information (PHI) question is wrong for your current organization if your company has both Legacy Zero Data Retention (ZDR) and a Business Associate Agreement (BAA). That organization might hold PHI already and must stay free of the no-PHI record. For a linked organization that processes no PHI but lacks Enterprise Frontier Safeguards (beta, Claude Platform), answering the question is the next step, with the account team as the contact when it doesn't appear. You reach it by clicking **Change** at the end of the Verification Portal's **Enterprise Frontier Safeguards** page.